When a winery discontinues a vintage, its developer wants the inventory system to retire the matching label on Claude projects automatically, and to open a new project and label category for the next harvest.

Those steps can't be scripted through the Admin API for project tags (beta, header `ce-project-tags-2026-10-09`). It creates neither projects nor tag keys, which are the label categories. An organization owner also handles these tasks at https://claude.ai/admin-settings/tags:

* Archiving or restoring a tag key
* Archiving or restoring a value on a key's list
* Switching a key between **Predefined values only** and **Any value**
* Allowing a key on chats and sessions, or requiring it on new ones

The inventory system can message the owner for those steps. Once the key and project exist, code can add values to the key's list and set tags on the project.